# Study Questions: What Claude Code and Computer Use Teach About Agents

These questions review agent design as taught in the Claude Academy course "Claude with Amazon Bedrock". An agent here means Claude working toward a goal through repeated tool calls.

**Which four qualities do successful agents have in common?**
They run a focused set of tools in loops. They gather context from their environment. They take on high-value tasks whose errors cost little. They are evaluated continuously. The list is derived from observing Claude Code and Computer Use.

**In the Claude Code example, what was the task and how many tool calls did it take?**
Claude Code was asked to write a test for a corner case of `document_path_to_markdown`. It used four calls: two file reads, one file update and one test run.

**How many of those calls changed the environment?**
Just one. The other three were purely for collecting information.

**What does Computer Use receive after a tool call while testing a web application?**
A screenshot comes back every time, whether the action was `screenshot`, `left_click` or `type`.

**Why does that returned image matter?**
It gives Claude immediate visual feedback about the interface's current state, and Claude uses it to adjust its next action.

**Which of the four qualities do both examples show most plainly?**
Context gathering. Claude Code spent three of its four calls learning about its environment, and Computer Use gets a fresh view of the interface from each call it makes.